# Comparison: what a Claude for Manufacturing run says about its dashboard

Every run that handles a live dashboard in the Claude for Manufacturing plugin ends its output with a dashboard line. Three forms exist: *Updated* with the URL, *Created* with the URL for a new dashboard, or the fallback sentence saying that the dashboard was not updated. On the Quality Register, a sensitivity line follows. Several irregular situations add a disclosure of their own.

| Situation | What the skill does | What the output must say |
|---|---|---|
| Publish returned a URL for an existing dashboard | Updates in place | *Updated*, with the URL |
| Dashboard created on a run that is not the first | Creates a second dashboard | That nothing with the fixed title was found, and that a renamed original keeps its history |
| Two artifacts share the exact title, no URL stored | Picks the most recently updated | Both URLs, and which one was used |
| Publish succeeded, record write failed | Page updated, history not | That the day's record was not stored and the trend will show a gap until that day is re-run |
| Tools unavailable or publish failed | Offers the page in the conversation | The fallback sentence |

The second and third rows both concern duplicates, but they arise at different moments. In the second, a rename has broken the exact-title lookup and the stored URL has been lost, so the run finds nothing. The advice given is to rename the old dashboard back and delete the new one. In the third, the duplicates already exist. A stored URL on the Open work page would settle the choice, and without one an unattended run cannot ask which artifact is right.